A connector can be authenticated yet switched off for a particular chat, and in `ListConnectors` output that state shows up as `connected: true` alongside `enabledInChat: false`. The right response is to let the advisor know it can be enabled in that chat. A `connected` value that is absent or `null` signals unknown status and should not be taken as disconnected. Claude is told to rely on `enabledInChat` over `connected` by the prospect-intake skill in Claude for Financial Advisors, Anthropic's plugin for Claude Cowork.